List fields in a Claude Tag Bundle credential update behave differently from fields that are left out. In the Claude Tag API (beta, Claude Enterprise organizations only), an omitted field keeps its stored value, while any list in the request replaces the stored list and doesn't extend it. This matters for a `bearer` credential, the type for an API key or token sent in an HTTP header: a rotation must contain every header that the credential needs. Bundles hold these credentials so that Claude can call outside services from Slack.